A consultant is auditing spend for an architecture firm's internal drafting assistant. The firm is on a seat-based Claude Enterprise plan. She pulls the organization's spending and token reports to work out a price per token, and finds less in them than the firm's activity led her to expect.

On seat-based Claude Enterprise plans, the two Usage and Cost Analytics API endpoints, `GET /v1/organizations/analytics/cost` and `GET /v1/organizations/analytics/usage`, both reflect usage credits only. The usual fallback for a failed Pricing page fetch, dividing cost amounts in cents by matching token counts over the same range, may therefore not produce rates for this organization.

If she can't derive them, she asks the firm for its current rates. Recalled prices are no substitute: a remembered number may appear only when nothing else is available and the firm still wants one, labeled "unverified - from memory" at every appearance.